Oldest first is the removal order for tool result clearing on the Claude API. Picture an agent that has run a long series of searches by the time its prompt crosses the clearing threshold: its earliest searches are the first to lose their results, and its latest ones are preserved. How many recent tool use/result pairs are preserved is configurable, with 3 as the default. The setting is `keep`, given in `tool_uses` on the `clear_tool_uses_20250919` context editing strategy (beta header `context-management-2025-06-27`).